**Decision guide: built-in component or extension in a commerce-agents agent**

Agents built on Anthropic's anthropics/commerce-agents packages display results through presentation components, which are tools whose calls the server enriches with real records before the host renders them. A developer who needs something on screen can work through three questions.

**Does the role already have a component for it?** A shopping agent's built-ins, found in `shopping_agent/enrichment.py`, are `present_products`, `present_comparison`, `present_plan`, `present_guide`, `present_order_status`, `checkout`, `present_suggestions` and `present_disclosure` (the last is registered only with `enable_disclosures`). For a merchant agent, `merchant_agent/enrichment.py` provides `present_metrics`, `present_digest`, `present_change_preview` and `present_suggestions`. If one of these fits, no new component is needed.

**If none fits, is the new name free?** The route for a new component is a `PresentationExtension`, a separately defined presentation tool given to the agent. It cannot take over a built-in by reusing its name, because `build_tools` rejects any extension whose name collides with a built-in. An extension also changes what is cached: its bytes become part of the cached tool list, a topic handled by the commerce-builder plugin's `commerce-prompt-caching` skill.

**Where should the code live?** The repository's own practice is to keep it in the vertical, meaning the example for one line of business. Its seven extensions, spread across travel, telecom and entertainment, each hold their types and their card in their own vertical, and none adds anything to a core package.

Suggestion chips are never a reason to write an extension, since `present_suggestions` is the only tool that carries them.